**Blocking labeled documents in Claude for Word**

*We tag files with Microsoft Purview sensitivity labels. Can we keep Claude in Word away from certain labels?*

Yes, on Enterprise plans. Your organization can block Microsoft Purview sensitivity labels in Claude. Once blocking is on, Claude for Word does not work with a document that carries a blocked label, and it does not upload an attached file that has one. A third case matters too: with blocking on, if Claude cannot read a document's label, it does not work with that document either. So a user who finds the add-in declining a document may be facing either a blocked label or an unreadable one.